**A wedding planner assistant that freezes mid-conversation**

An event-planning app runs its assistant on Claude Managed Agents. When a couple asks it to collect quotes from caterers, the quote tool takes several minutes. The couple then asks for a draft of the invitation wording, and nothing comes back until the quotes arrive.

That silence is the default behavior. An ordinary tool call holds up the agent until the result comes in, so it can't answer or do other work in the meantime.

Async tools address this. They let the agent keep working and respond to messages while its tool calls run, so the invitation draft can proceed during the quote search. The feature is in beta on select models and needs the beta header `managed-agents-2026-04-01`. Set `async_tools` to `{"type": "enabled"}` when you create the session.